Farmers on the free plan of a crop advisory app get answers from one Claude model, and subscribers get another. Both plans read the same tool descriptions, which the developer has just improved while testing on the subscriber model alone.

That gain cannot be assumed for the free plan. Failures are model-dependent, so a win measured on one model doesn't transfer by default. The `/claude-api hillclimb` workflow, which tunes an app against a fixed eval, includes a second-model check for any artifact that will serve more than one model.

The procedure is short: take the winning version, re-run it once on the other model or models before recommending it, and put per-model numbers in the final report. The crop app's report would show one result for each plan's model. An artifact serving a single model doesn't need the check.